**Agent loops that add many content blocks between calls**

An agent that appends more than roughly 20 content blocks between Claude API calls needs extra care with prompt caching. The reason is a limit on how far the cache search reaches: starting at a breakpoint, it looks back across only ~20 blocks. Auto caching provides just one breakpoint, which slides to the last cacheable block as the conversation grows. For such a loop, place `cache_control` markers yourself, a technique called explicit breakpoints.